**My understanding is that Agemo picked Claude for CodeWords because of how it writes code. Have I got that right, and where does Cody come in?**

That is right: Agemo chose Claude for its code generation capabilities. Cody is the AI workflow builder inside CodeWords, Agemo's automation platform for non-technical users. Co-founder Osman Ramadan said the company built its agentic architecture around Claude and designed Cody to produce code of a particular kind. In his words, quoted in Anthropic's case study: "By building the agentic architecture around Claude, we designed Cody, our AI workflow builder to excel at producing clean, community-adopted code that aligns with our best practices."